The IT team at a furniture company runs a Slack channel called #ask-it. Dana, the team lead, spends her mornings scrolling through it, answering the same laptop questions, noticing that three people reported one printer outage, and forwarding the rest to colleagues. She wants help with the sorting.

Claude Tag, which is Claude working inside Slack, can triage an intake channel like this one, or #design-requests or #legal-help. Setup takes two messages, pasted into the channel in order. The first gives Claude a standing role and the second schedules a weekly rollup.

Afterwards, when someone tags `@Claude` on a request, Claude replies in that thread. It answers what it can, flags duplicates, and routes the rest to an owner. The weekly rollup arrives as a top-level post in the same channel and sweeps up anything that wasn't tagged.